**Q: Is there a Claude walkthrough for hiring at a nonprofit? I want one that doesn't stop at the job ad.**

Yes. Claude Academy has a tutorial called "Hire and onboard a new team member with Claude," which belongs to Claude for Nonprofits in Action. It is built on Claude Cowork, and its scope runs past the posting: it begins with an open role and carries the hire through the new team member's first 90 days. Along the way, Claude prepares the hiring materials, plans the onboarding once someone is hired, and answers a question from the new employee using the handbook. If you need help on both sides of the hiring decision, that is the tutorial to open.